A data analyst notices that several add-ons have vanished from Claude Code. All of them came from one marketplace, a catalog Claude Code installs plugins from, which she added earlier from a hobbyist's repository. She refreshes it in her shell:

```shell
claude plugin marketplace update claude-community
```

The output begins with `Marketplace "claude-community" is registered from an untrusted source`.

Some marketplace names, `claude-community` among them, are reserved for official Anthropic marketplaces, and only repositories from `github.com/anthropics/` can use a reserved name. Her marketplace is registered under such a name, but its registered source isn't an `anthropics` GitHub repository, so the marketplace and the plugins installed from it stop loading. The full message names the reserved name and the fix, which is to remove the marketplace and re-add it from the official source.